An operations manager at an advisory firm lists the jobs that fill the team's week: bringing on new clients, getting ready for meetings, writing up what came out of them, reviewing portfolios, assembling proposals and checking material for compliance. He wonders whether a general AI assistant can be fitted to that list without building each process himself.

The Claude for Financial Advisors plugin, a bundle of skills installed in Claude, exists for that purpose. According to Anthropic, it tailors Claude to advisor workflows like client onboarding, meeting preparation and follow-up, portfolio reviews, proposals and compliance reviews. Anthropic calls these ready-to-run workflows and says review steps and audit trails are built in, so the manager does not have to add them. He installs the plugin from the plugin directory in Claude and uses the workflows that match his list.